An ebook publisher's production assistant has grown to five custom tools: fetch a manuscript's metadata, check a chapter title, build the print edition, run the layout test suite, and submit a conversion job to a partner's server. The developer wants to know which ones deserve a "start now, report later" treatment.

Async tools on the Claude Messages API are intended for custom tools that take minutes, and the typical cases are a test run, a build, or a job on another system. The last three tools match that list. For each of them, the application replies immediately with a `tool_result` that has `status: "running"`, sends another `tool_result` for the same call when the work ends, and declares the wait tool in `tools`.

The metadata fetch and the title check return in seconds, so ordinary results are simpler for them. Sending a result later usually costs another request and a response.